The invoice-summarizing tool at a small accounting software company runs in two places. Its developer, Marek, edits and tests it on his laptop, and an automated CI pipeline runs it after each commit. He assumes that both places should prove their identity to the Claude API in the same way.

Claude Platform recommends a different method for each. For local development, the recommended approach is signing in with the `ant` CLI, the command-line tool for the Claude API:

```bash
ant auth login
```

The Anthropic SDK and the CLI then use those credentials automatically, unless `ANTHROPIC_API_KEY` is set. For code that runs in CI, or on a server with an identity provider, the guidance is to set up Workload Identity Federation instead. Marek therefore signs in with the CLI on his laptop and configures Workload Identity Federation for the pipeline.